Parallel tool use is the Claude API behavior in which Claude calls more than one tool in a single response. It is on by default, so a request needs no setting to enable it. Such a response has a `stop_reason` of `tool_use`, and its one assistant turn can hold several `tool_use` blocks, each of which is a request to run a tool. An application that handles tool calls should be ready for more than one block per turn.